After playing with the globe example in Claude Desktop, a hobbyist developer named Jonas wants to see whether Claude can change what an app displays on screen. He plans to experiment on the example itself.

The example won't work for that test. An MCP App is interactive UI that an MCP server renders inside a Claude conversation, and three of its capabilities need a connector backed by a remote server: app tools, entry points, and embedded websites. Claude Desktop runs the MCP Apps example servers as local servers.

Jonas should test with his own server instead and add it to Claude as a custom connector. Since his server runs on his laptop, he exposes it through a tunnel first. He also checks his organization's access, because app tools, entry points, and embedded websites in custom connectors aren't available in every organization.